For a status screen that shows which networks may use Claude, an intern at an accounting-software firm on Claude Enterprise borrows the key that the network team uses for edits. The screen only displays data, so it should get an Enterprise Admin API key with `read:ip_allowlist`, the scope that reads the IP allowlist through the Admin API (beta, header `anthropic-beta: admin-ip-allowlist-2026-10-22`).

The borrowed key has `write:ip_allowlist`, which can replace the whole list. Whoever holds such a credential can widen the list to admit every IPv4 address, or block every system that the allowlist covers except their own. In a Claude Console organization, that blocking includes production API traffic.

The Enterprise key also outlasts its creator's position: with `write:ip_allowlist`, it keeps working after that person changes role or leaves. The primary owner creates the read-only key in claude.ai, in the organization whose list the screen shows.